**Q: I've heard that payroll-prep in Anthropic's Small Business plugin flags pay cuts as well as raises. True? And what else about pay setup does it watch?**

True. Any change in a person's pay rate since the last run is flagged, whether up or down, and the flag shows both rates and the effective date. The skill's pay setup checks also raise flags to the owner for these cases:

- A person's classification changed, such as hourly to salary or employee to contractor.
- A new person appears with no hire record.
- Someone who was on the last run is missing from this one.
- A salaried person has logged hours that suggest an unpaid partial week.

The sample rate flag begins: "Luis's rate reads USD 32.00 this period, USD 29.50 last period."